**Theory-of-change diagrams in Claude chat**

Claude can draw a nonprofit program's theory of change directly inside a chat conversation. A theory of change is the causal logic that explains how a program's work leads to its results. Claude renders it inline as a chain of connected boxes that run from inputs through outcomes to impact, using the standard logic model categories. Every arrow between two boxes is clickable, and a click brings up a short note naming the assumption that the link depends on.